Streamed requests are within the scope of server-side fallback, the Claude API beta that reruns a request on another model after a safety classifier refuses it. When the request includes `fallbacks`, a different model can take over while the stream is in progress. Two consequences deserve attention. Each attempt's `max_tokens` caps only that attempt's output, so the total for the stream can be higher. With structured outputs, a refusal partway through can leave unfinished JSON ahead of the `fallback` block, so the client should read the last `text` block.